Ever since an administrator at a media company added the company's own MCP server to `managedMcpServers` in Claude Desktop on 3P (third-party deployment), servers from repositories' `.mcp.json` files have stopped connecting in Claude Code. She likes the result and has come to depend on it, although she never asked for it directly.

Having a server in `managedMcpServers` does block MCP servers from users' and repositories' Claude Code files, but that holds until January 6, 2027, at the earliest. The dedicated key is `strictPluginOnlyCustomization`. Before that date she should update all devices to a version that has the key (19.56994.0 or later), and then set it:

```json
{"strictPluginOnlyCustomization": ["mcp"]}
```

Only `["mcp"]` has an effect. Plugins' servers and servers that users add in the app still connect, and Claude Code managed settings usually win without `parentSettingsBehavior: merge`.